**`change.patch` does two jobs**

`change.patch`, saved in the directory `vN/` for round N, serves eval hill-climbing on a Claude-powered app in two ways. It documents what the round altered in the codebase, and it lets that alteration be reverted cleanly. Normally the diff runs from the earlier version of a file to the edited one. A brand-new artifact has no earlier version, so its diff is taken against `/dev/null`.